**What should I know before attaching our own key to an EFS workspace?**

*I'd like to try our key on a live workspace and remove it if something breaks. Does it apply immediately?*

A trial like that won't work, because attaching a key is permanent. In Enterprise Frontier Safeguards (EFS, in beta on Claude Platform), you encrypt a workspace's data with a customer-managed key by choosing it under **Encryption key** in the Claude Console. The key must already be created in your key management service and registered with Anthropic.

Don't expect an instant change either. If the workspace is already serving traffic, up to a day can pass after saving before the key takes effect. A key also disables some features, so review the limitations of customer-managed keys before you save.